**A plugin that was waiting for review in our organization library just vanished from the queue, and no reviewer touched it. Would that show up as a denial?**

A withdrawal has its own activity type. The Compliance API feed at `GET /v1/compliance/activities` records `org_library_submission_withdrawn` when a pending submission is withdrawn before any reviewer decides on it. Its `reason` field gives the cause as "requester", "source_removed" or "unspecified". The record also includes `library_submission_id` for the submission, `source_plugin_id` for the member's own skill or plugin that had been submitted, and `source_kind`, which is "plugin", "skill" or "unspecified". Denials appear instead under `org_library_submission_resolved` with `decision` set to "denied".